**Q: If Claude writes code and opens pull requests, does it also review them? And what would my engineers still be doing?**

Claude works both sides of pull request review. It reviews incoming PRs against your organization's policies, and it addresses review comments left on its own PRs. In a traditional process, review capacity depends on human output: a PR waits for someone to read all of it, quality varies with the reviewer's load, and the author chases while the backlog grows. With Claude in the loop, every PR gets an identical set of review passes, and the findings are ranked by severity. Your engineers move up a level and judge intent and risk: does the change do what the plan intended, and is the risk acceptable?